**The `issuer` value required for brokered sign-in**

The `issuer` field in `inferenceGatewayOidc`, `inferenceIdpOidc` or `inferenceVertexWorkforceOidc` determines whether Claude Desktop on 3P can use the OS identity broker, the operating system's built-in Microsoft sign-in component. Those keys configure the LLM gateway, Amazon Bedrock and Workforce Identity sign-in flows respectively. The broker is available for them only when the identity provider is Microsoft Entra ID, so `issuer` must have this form:

```
https://login.microsoftonline.com/TENANT_ID/v2.0
```